**"must be same-origin" in Claude Desktop's `main.log`**

A `main.log` entry saying that an address "must be same-origin" as the configured host points to a wrong `bootstrapUrl`, the profile key holding the Claude for Government address. The key names an alias that the agency operates rather than the host provided to the agency. Sign-in fails as soon as the user chooses **Sign in with your organization**, and the screen can say **This server isn't set up for sign-in**. Set `bootstrapUrl` to the provided host exactly as provided, redeploy the profile, then fully quit and reopen Claude Desktop.